`available_models`, the key that overrides the Claude Office add-in's model picker, accepts its value in two formats. The simpler one is a comma-separated list of model ids. The other is a JSON array whose items are ids, `{id, label}` objects, or a mix of both, and it is the one to use when the labels shown in the picker matter.

```bash
# comma-separated ids
available_models='claude-opus-4-8,claude-sonnet-5'

# JSON array
available_models='[{"id":"claude-opus-4-8","label":"Opus 4.8"},"claude-sonnet-5"]'
```